**Three conditions that make a request an async tools request**

Async tools are in use, as far as the Claude Messages API is concerned, when a request has any one of three things. The first is the wait tool, whose name is always `wait`. The second is a running result, a `tool_result` with `status: "running"`. The third is a late result, one that follows an earlier result of the same call. A single condition is enough, and restrictions such as model support for async tools then apply.